A backend developer messages Yuki, the tooling administrator: "I picked the newly released Claude model, and Claude Code said `Switched to` something else." Another developer got `There's an issue with the selected model`. All of their traffic passes through a server that Yuki maintains.

Both symptoms appear when a new Claude model becomes available and the LLM gateway hasn't kept up. A gateway forwards Claude Code requests to a provider and maps each model name that developers use to an upstream model, in most products through a model list or routing table in its own configuration.

Yuki takes these steps:

1. Add the new model name to the gateway's routing configuration.
2. Re-run the routing check.
3. Update the managed settings, the configuration pushed to developer machines, if she distributes `ANTHROPIC_MODEL` or the default-model variables.